At the end of each calendar month, some Claude Console organizations get an invoice from Stripe, which they settle by entering their payment details in Stripe. The amount reflects Claude API calls, Console usage and any other services associated with the account, added together by Anthropic and priced at standard pay-as-you-go rates. Organizations billed like this have an arrangement made through Anthropic's Sales team, known as monthly invoicing.